For everyday shell work, an agent in a Claude Managed Agents (beta) `cloud` environment has tools in place. Version control is `git`, HTTP requests use `curl` or `wget`, JSON and YAML go through `jq` and `yq`, and archives through `tar`, `zip`, and `unzip`. Fast file search is `ripgrep` (`rg`), builds use `make` or `cmake`, and terminal multiplexing is `tmux`. Text handling relies on `sed`, `awk`, `grep`, the editors `vim` and `nano`, and `diff` and `patch`. Container management is offered by `docker`, with only limited availability.